**Q: I set up a recurring job in the Claude Code desktop app last week and now I can't find where to change it. Where do these things live?**

Local scheduled tasks in Claude Code Desktop are managed from each task's detail page. Go to the **Code** tab and click **Scheduled** in the sidebar. If your app still shows the feature under its earlier name, the sidebar item reads **Routines** instead. Click your task in the list and its detail page opens. Everything you'd want to do to the task is there: run it immediately, pause or resume it, edit it, look through its run history, review the tool permissions you've saved for it, or delete it.